Checking an MCP server's scope and address in VS Code is possible on the server's own page when Claude Code's extension is using its new look. That detail arrived in Claude Code 2.1.336 with two other MCP dialog improvements: signing in to a claude.ai connector now reports how the sign-in ends, and the Command field splits a plain command line that is pasted into it.